**Session types for voice conversations in Claude Code**

Voice conversations in Claude Code on web and desktop work in two kinds of session: cloud sessions and local sessions. In either kind, the user starts speaking with Claude by selecting Talk to Claude in the session. The claude.com changelog puts it as "Voice works in cloud and local sessions" and lists the feature as being in beta.